Accuracy needs its own measurement before a team delegates routine Claude work that has a long cost tail. Anthropic's supporting result counted a problem only if the delegated configuration got it right in all runs, and it came from earlier models working on an easy slice of BrowseComp. Testing this case first, on both correctness and spend, is the advice for anyone considering the orchestrator strategy, where a frontier model hands subtasks to cheaper workers.